**Q: My agent's MCP tool returns a list of links, then `web_fetch` refuses them with `url_not_in_prior_context`. They're clearly in the session, so what counts?**

Only certain places count. On October 7, 2026, to reduce the risk of data exfiltration, the Claude Managed Agents `web_fetch` tool began fetching only URLs that had already appeared in the session, for example in the text of a user message, in a `web_search` result, or in a page that `web_fetch` returned earlier.

A URL doesn't qualify if it appears only in Claude's own output, the agent's system prompt, an attached document, or the output of a tool such as `bash`, `read`, or an MCP tool. To let the agent fetch those links, send them in the text of a `user.message` event.